After a customer disputes a quote from a moving company's agent, a support engineer wants a printout of everything recorded in that session, and has started writing a loop to fetch it page by page. The Anthropic Go SDK already does the paging for Claude Managed Agents. `client.Beta.Sessions.Events.ListAutoPaging` takes the session ID and `anthropic.BetaSessionEventListParams{}` and returns an iterator over the session's events.

```go
iter := client.Beta.Sessions.Events.ListAutoPaging(ctx, session.ID, anthropic.BetaSessionEventListParams{})
for iter.Next() {
    event := iter.Current()
    fmt.Printf("%s: %s\n", event.Type, event.ID)
}
if err := iter.Err(); err != nil {
    panic(err)
}
```

`iter.Next()` advances, `iter.Current()` returns the event, and each event has a `Type` and an `ID`. The call hands back only the iterator, so errors are read from `iter.Err()` once the loop has ended.